**How long engines stay on a host that nobody connects to**

Thirty days without a connection from Claude Desktop is the point at which a remote server and its Claude Code engines stop on a Linux or macOS host used for SSH remote sessions. Administrators of Linux hosts who find that too long can choose a smaller value covering all SSH users, provided every connecting device runs Claude Desktop 6.6395.0 or later. This cutoff is the host's no-connection time limit.